**Q: We got `too_many_listed_tag_values` from the Claude API. I take it the tag key's list is full and someone has to archive values before there's room?**

That's right. The project tag error `too_many_listed_tag_values`, returned with HTTP status 400, means the tag key already has the maximum number of active values on its list. The remedy is to archive values first, and that is done in claude.ai's settings. The limit in question concerns active values on the list, which separates this error from `too_many_unlisted_tag_values`, a different code about values that are not on a key's list. The Claude API's beta Project Tag Keys reference gives `BetaTooManyListedTagValuesErrorDetails` as this error's `details` type.